**How to plan a move from 1.x to 2.0.0 of the Anthropic Python SDK**

The Anthropic Python SDK (anthropic-sdk-python) went from version 1.17.0 straight to 2.0.0 on 2026-10-21. An application last updated before mid-October 2026 crosses several changes on the way, and it helps to review them in order.

1. **Treat the API version as the breaking item.** Version 2.0.0 added support for the new API version 2026-10-21, and that was the change marked as breaking. Test against it before releasing the upgrade.

2. **Review code that reads streams.** Server-sent events are the named messages that a server pushes over a streaming response. In version 1.16.0 (2026-10-20) the client started yielding such events even when it does not recognize their names, so a loop over events should have a path for names it was not written for.

3. **Check Google Cloud usage.** Version 1.16.0 also moved the SDK's Google Cloud integration to the v1 endpoints and added the organization endpoint.

4. **Revisit spend limit code.** Version 1.15.0 (2026-10-15) began returning a Console organization's usage-tier spend cap as a spend limit, and that limit is read-only. With 2.0.0, listing spend limits gained a `workspace_id` filter and the `usage_tier` scope type.

5. **Note the new Messages fields.** Version 1.15.0 added the `speed` parameter and `usage.speed` to Messages. It also added `between_tools` to the thinking types listed in model capabilities, so code that enumerates those types has one more value to handle.

The first four steps concern behavior that existing code may already depend on. The fifth is mostly about new options that come with the upgrade.